close-month, the month-end skill in Anthropic's small-business plugin, has one required connection: a ledger. MYOB, NetSuite, QuickBooks, Xero and Zoho Books all qualify, and the skill treats them as peers, using whichever is connected. Gusto, PayPal, Ramp, Shopify, Square and Stripe are optional and are used when they are connected. The skill falls back to statement or CSV uploads otherwise.